**Obtaining recording permission in a Zoom Meeting SDK Windows app**

Recording permission can be obtained in four ways with the Zoom Meeting SDK for Windows. The app can wait until the host grants it, or ask for it by calling `RequestLocalRecordingPrivilege()`. It can instead join as host using `onBehalfToken`, or set a recording token in the JoinParam:

```cpp
params.app_privilege_token = recording_token.c_str();
```

The Windows reference in the Zoom plugin of Anthropic's knowledge-work-plugins repository lists these as fixes for the problem it titles "Cannot start raw recording", whose cause is missing recording permission.